A broken lead form, leads landing in a mailbox nobody reads, and tracking that double-counts are the three things to check when an ad account's numbers look healthy but the phone is not ringing. In that situation the quiet phone is to be believed over the metrics. The guidance comes from Anthropic's Small Business plugin, in the diagnostics reference of its ad-manager skill.